The first check is the run with which risk detection begins in self-hosted Claude Managed Agents, and it reaches back 28 days. Sessions from that period are what it reviews, with each review calling Claude Haiku 5.5 through the server's inference provider. Later checks run daily and cover new and changed sessions since the last check. Like any check, the first one stops at the daily spend limit of $2,000 USD at list prices.